"Hire and onboard a new team member with Claude" is a Claude Academy example for nonprofits. It follows an operations manager who has an open seat for a development associate. The example spans the period from the open role to the first 90 days, so it covers both hiring and onboarding. It appears under "See Claude for Nonprofits in action" in the Claude for nonprofits collection.